Customer-paid traffic from a sermon-and-bulletin drafting app goes through, but every request that the company tries to fund itself is rejected with `linked_billing_required`.

The code belongs to Linked billing, the beta feature that charges Claude API requests to a customer's Claude organization. It means that Anthropic has limited the app's organization to billing customers, and the request tried to pay for itself, either by omitting `billing_policy` or by setting `bill_to` to `"self"`. Swapping one form for the other brings the same refusal.

Such an organization must bill the customer. The request names the congregation's linked user profile in `anthropic-user-profile-id`, sends the `user-profiles-billing-2026-10-01` beta header, and includes:

```json
{"billing_policy": {"type": "billing_policy", "bill_to": "user_profile"}}
```

The profile ID needs checking on each request. Naming another linked customer's profile bills that customer's organization, and no error reports it.